Logs from a game-modding support bot look inconsistent to its maintainer. A player asks which folder holds save files, and `claude-opus-5-6` replies with almost no deliberation. Another player pastes a script that crashes only after the third level loads, and the same model with the same settings reasons at length. The maintainer suspects a misconfiguration.

This is adaptive thinking working as intended. Thinking lets Claude reason before it answers, and Claude itself determines how much of it a request needs. A one-fact question gets little thinking or none, while a tricky bug gets a lot. The bot's Messages API calls set `thinking={"type": "adaptive"}` in Python, and no per-question sorting is required.

If the overall balance is wrong, the effort setting changes how readily and how deeply Claude thinks: higher when answers are shallow, lower when routine requests cost too much or take too long.